Before writing any application code, the developer of a hiking-trail description tool likes to try an API by hand in an HTTP client. The company has signed up for Claude Platform on AWS, and the blank request form needs a host, a path, and credentials.

The host and path follow these patterns, with the AWS region and the Claude API endpoint filled in:

```
aws-external-anthropic.{region}.api.aws
/v1/{endpoint}
```

The API surface is the Claude API, so paths look like the ones used with a direct Anthropic account. For credentials there are two choices: sign the request with AWS IAM using SigV4, the AWS request-signing scheme, or supply a Claude Platform on AWS API key. To try a beta feature, the developer adds an `anthropic-beta` header, which passes through, subject to some feature limitations.